**Q: I worry about tiering turning into tracking. My understanding is that the groups in a k12-lesson-differentiation math plan are meant to be temporary and can shift after the exit ticket. Have I got that right?**

You have. Rule R5 in the math reference of Anthropic's k12-lesson-differentiation skill requires what it calls flexible-grouping language in the teacher plan. Tier assignments are tied to evidence from the particular lesson being taught, and the plan must state explicitly that they can be revised after the formative check, which is a tiered exit ticket or mid-lesson prompt. The reference says these assignments are "Not static ability tracks." A student's placement in the below, at or above tier is thus a decision about that lesson's evidence.